**Q: If I paste our investigator's brochure and Phase 1 results into my opening message, the anthropics/healthcare clinical trial skill keeps that material for later steps, correct?**

Correct. When the user's initial prompt includes substantial documentation, the Clinical Trial Initialization Skill in Anthropic's clinical-trial-protocol skill tells Claude to capture it as "initial_context". It is preserved in the waypoint file, the JSON metadata file that later protocol development steps use. The skill lists the kinds of material this might include: detailed technical specifications or an investigator's brochure; research findings or preliminary data such as preclinical or Phase 1/2 results; competitive analysis or market research; technical architecture descriptions or chemistry data; engineering design documents or a manufacturing process; and clinical rationale or preliminary efficacy/safety evidence.